*Curious beginner here! When Claude boils my long chat down into a summary, how does it decide what's worth keeping? Is it aiming for a nice recap, or something else?*

The aim is continuity. Threshold compaction in the Claude Messages API (beta, `compact_20260112` edit) uses default prompts that vary by model, and one of them shows the intent well. It presents the conversation as "a partial transcript for the initial task above" and asks for a summary of it. It then explains that Claude needs the summary to keep making progress in a future context, where the raw history may not be accessible and will be replaced by the summary. Claude is asked to write down "anything that would be helpful, including the state, next steps, learnings etc." and to wrap the result in a `<summary></summary>` block.